Size, mass, orbit and distance for every confirmed planet beyond our solar system are available as a spreadsheet for practicing visualization with Claude. It is one option among three open datasets in lesson 33 of the Claude Academy beta course AI Fluency for Scientists. If you publish anything from it, give credit to its provider, the NASA Exoplanet Archive, which Caltech operates.